A graduate student comparing how open-source projects change their own rules assumes that any serious project leaves such changes open for a month of feedback. Her table has a blank cell for the Model Context Protocol (MCP), and she is about to write in "30 days".

That entry would be wrong. SEP-2085, the Final-status proposal on MCP succession and amendment created 2025-12-05, did consider longer comment periods for governance amendments, with 30 days as its example, and deemed them excessive. The reason it gave was that the project already holds regular bi-weekly Core Maintainer meetings. The accepted minimum before a vote is five days.

A 30-day figure does appear in SEP-2085, but for something else: it is the deadline for Core Maintainers to appoint a successor when no Lead Maintainers remain. The proposal is a historical record, so later changes are not shown.